# Troubleshooting: `claude plugin validate` complains about a plugin's source or files

In a Claude Code `marketplace.json`, each plugin entry has a `source` that says where the plugin is fetched from. Relative sources resolve from the marketplace root, the directory that contains `.claude-plugin/`. Messages identify an entry by index, as in `plugins.1.source` or `plugins[1].source`.

**`Invalid input` (Error).** The `source` matches no source type. Look for an unknown type, a required field that is missing or of the wrong type (such as `github` without `repo`), or an `npm` `package` containing `..`.

**`Invalid string: must start with "./"` (Error).** A relative path lacks its leading `./`. Write `./plugins/linter` instead of `plugins/linter`. The value `"."` and a bare name under `metadata.pluginRoot` are exempt. Claude Code versions before v2.1.285 printed `Invalid input` for this mistake, so check the prefix if you run an older version.

**`Path contains ".."` (Error).** The relative `source` escapes the marketplace root.

**`'unsupported' is a parse-time placeholder and cannot be authored` (Error).** The entry uses `unsupported` as its source type. Replace it with a real plugin source type.

**`Local source "x" is or traverses a symlink, so <path> was not read` (Warning).** The validator skipped that path because the local source is a symlink or passes through one.

**`<path> is a link. Claude Code may unpack the plugin's MCP bundles through it and write outside the plugin. Delete it.` (Error).** The plugin ships a link at or inside a `.mcpb-cache` folder. Remove the link.

**`Entry declares version "x" but <path>/plugin.json says "y"` (Warning).** A relative-path entry and the plugin's own manifest disagree about the version. The value in `plugin.json` is the one used at install time.